**Several Telegram bots on one machine with Claude Code**

A user of the Claude Code Telegram plugin might want two or more bots on the same computer, each with its own bot token and its own allowlist. The plugin supports this arrangement when every instance is given a directory of its own. The directory is chosen per instance by setting `TELEGRAM_STATE_DIR` to a different path.